**Q: Am I right that the ARAG Spain connector for Claude already covers ARAG's whole range of policies?**

No. At launch, the ARAG Spain connector for Claude supports one product, ARAG Home Rental. That is an insurance product designed for landlords of residential properties in Spain, so the connector initially addresses people who rent out a home there. The plural name, ARAG Spain Insurance Products, can suggest a wider catalogue, but its listing in the Claude marketplace says only that additional ARAG products may be added in future phases. The listing describes those additions as a possibility and names no further products.